**I've had my Gmail and calendar hooked up to Claude for a while. I figured those only work in typed chats. True?**

That isn't the case. In voice mode, Claude's beta feature for spoken conversations, Claude can use web search and the tools you have connected, such as Gmail, Google Calendar, Google Docs, and Slack. You could ask it to catch you up on email or check your calendar before a meeting.

Connected tools behave as they do in text chat and follow your plan's rules: the Free plan allows one connected tool, and paid plans allow more. Voice mode can't show every result on screen, and using several tools at once can add a short delay.